Prompts, responses, and model reasoning that have been encrypted in Anthropic's format are stored in the customer's own bucket under the Enterprise Frontier Safeguards (EFS) beta. They exist for automated safety monitoring, and the customer's team is unable to read them. The name for this category is Sealed Safety Data. The other two EFS categories are Transcripts and Safety Correspondence.